A hobbyist programmer has edited several Python files in the Computer Use Demo and wants to catch style slips and type mistakes on her own machine before any reviewer sees them.

The demo's CONTRIBUTING.md, in anthropics/claude-quickstarts, names three code quality tools. Ruff handles both linting and formatting, with one command for each:

```bash
ruff check .
ruff format .
```

The first command lints and the second formats. If she wants to see which rules are enabled, they are in `ruff.toml`. Pyright does the type checking, and its configuration is in a different file, `pyproject.toml`. Pre-commit runs automated checks before commits, and its hooks are installed during setup with `pre-commit install`.

All three matter at submission time, since the pull request process requires Ruff linting, type checking and the pre-commit hooks to pass.